**Naming a Claude Tag Bundle**

Two Claude Tag Bundles, the named sets of access that Claude uses in Slack, are allowed to share a name, so names are not unique. The constraints that do apply concern form: one line only, not blank, and no more than 200 bytes of UTF-8. To rename a Bundle through the Claude API's beta Update Bundle endpoint, a request sets the optional string parameter `display_name`:

```json
{ "display_name": "Support" }
```